**Which tools supported Claude's linked billing at launch?**

When Anthropic launched linked billing on the Claude Platform in beta on November 17, 2026, the platforms supporting it included Asana, ClickHouse, Factory, Gumloop, Harness, Higgsfield AI, Kilo Code, Linear, Major, Mintlify, Omni, OpenArt, Niteshift, Railway, Ramp, Runlayer, Tessera, Tines and Warp. Linked billing lets the customers of such third-party platforms pay for Claude API usage through their own Claude Platform organization without sharing an API key. That list describes launch day. Customers can find platforms that offer linked billing on Claude Marketplace.